An engineer at a small medtech startup has built a wearable nerve stimulator and has been asked to help start its clinical study plan. He wants to gather his notes before the first session.

When the intervention is a device, Step 2 of the Clinical Trial Initialization Skill, part of the clinical-trial-protocol skill in Anthropic's anthropics/healthcare repository, has Claude ask for five items:

1. **Device Name**: the official or working name.
2. **Device Description**: a brief technical description, 2-3 sentences, of what the device is and how it works.
3. **Intended Use**: the medical indication, condition or procedure it is meant for.
4. **Target Population**: who will use or benefit from it, such as patients, specific age groups or a disease stage.
5. **Special Considerations**: unique features, novel technology or clinical concerns.

A working name is acceptable, so he need not wait for a final brand. His answers go into the metadata file that later protocol steps use.